An existing brief in the working folder should not be replaced without the advisor's permission, and a document carrying client data should contain only what the review requires. Both rules govern the markdown file that Claude writes first when preparing an alternative-investments review. Claude asks before writing whenever that file already exists. These instructions belong to the output step of /alts-brief, a skill in Anthropic's Claude for Financial Advisors plugin, published in the GitHub repository anthropics/claude-for-financial-advisors.